A designer at a travel agency dislikes how her itinerary panel looks pasted into the chat, with fonts and colors that clash with everything around it. She asks what the panel can learn about the surrounding interface.

For MCP app widgets using `@modelcontextprotocol/ext-apps`, the host context holds the answer. It is read with `app.getHostContext()` after `connect()`, and updates arrive through `app.onhostcontextchanged`. The messaging reference in Anthropic's `build-mcp-app` skill lists these fields among others:

- `theme` is `"light"` or `"dark"`, and is used to toggle a `.dark` class.
- `styles.variables` holds the host's CSS tokens, which are passed to `applyHostStyleVariables()` so colors and fonts match the host chrome.
- `displayMode` is the current mode, and `availableDisplayModes` tells which `requestDisplayMode` targets are valid.

For the clashing fonts and colors, `styles.variables` is the field she needs.